**Can I reuse a prompting tip that mentions a different Claude model?**

*A technique in Anthropic's prompting best practices names one particular Claude model. They're all Claude, so I assume it works the same on mine?*

Don't assume that. The general prompting techniques apply to current Claude models, with one exception: a technique that names a model. Read such a technique as something that was measured on that named model. Before applying it to another model, test it against your own evaluations, meaning the tests you use to check output quality for your application. A technique with no model named, such as giving clear and explicit instructions, applies across current Claude models.